Before she can ask Claude anything about last week's email campaign, Marisol downloads a spreadsheet from HubSpot and uploads it to the chat. The next week she does it again. She also wonders how much Claude would see if it had a direct line to the tool.

A connector removes the download step. In Claude, a connector gives access to a tool the team already uses, such as HubSpot. With it in place, Claude can look up her channel numbers itself, so nothing has to be exported and uploaded first.

On her second question, Claude works through Marisol's own account in each connected tool, which means it has the same access she does. Depending on her permission setting, Claude asks for her approval before an action such as saving a draft or changing a record.